To have a release workflow picked up as a skill when a Claude Managed Agents session mounts your GitHub repository, give it its own directory directly under the root skills folder. Its instructions go in `.claude/skills/release-process/SKILL.md`, and a helper script can ship as `.claude/skills/release-process/scripts/run_checks.sh`. The general pattern that discovery in the Managed Agents beta matches, exactly one directory level deep at the repository root, is `.claude/skills/<skill-name>/SKILL.md`.